The sequence `agents.create`, then `sessions.create`, starts Claude Managed Agents work in the TypeScript SDK. Here `client` is an `Anthropic` instance and `environment` was created earlier:

```typescript
const agent = await client.beta.agents.create({
  name: "Coding Assistant",
  model: "claude-opus-5-6",
  tools: [
    {
      type: "agent_toolset_20260401",
      default_config: { enabled: true, permission_policy: { type: "auto" } },
      configs: [
        { name: "web_fetch", enabled: false },
        { name: "web_search", enabled: false },
      ],
    },
  ],
});

const session = await client.beta.sessions.create({
  agent: { type: "agent", id: agent.id, version: agent.version },
  environment_id: environment.id,
  async_tools: { type: "enabled" },
});
```

The first call belongs in setup in production and should not run per request. Because the policy is `auto`, tool calls may pause for approval, and an unwatched run answers them with `deny`.